To investigate a billing question, an engineer on a bakery-ordering assistant changed the retry code so that the credit token travels as an object with `mode: "best_effort"` set. Now the Claude API rejects the retry with a 400 `invalid_request_error`:

```text
fallback_credit_token: Input should be a valid string
```

The token is part of fallback credit, a Claude Platform beta that lets a request refused by one model be retried on another without paying to cache the conversation twice. This message means the token arrived in object form on a request that lacks the `fallback-credit-2026-07-01` beta.

One fix is to add the beta:

```text
anthropic-beta: fallback-credit-2026-07-01
```

The other is to send the token as a plain string. When changing headers, keep the same betas on the refused request and the retry, because a beta on only one of them can fail the match.